**Cloud credentials in `env` and the Enterprise Admin Console**

Cloud credentials placed in `env` in Claude Code's managed settings can't be moved into the Enterprise Admin Console. Each developer needs their own credentials instead. There are exceptions: developers who sign in to an Amazon Bedrock proxy through the organization's identity provider, and developers whom Claude Code signs in with in-app Google, Workforce Identity, or Entra ID sign-in. The console's **Connection** page can name an AWS profile, a credentials file, or a helper script, but whatever it names must already be on the computer.